Each pronunciation tip in a language-learning app should fit on a small card, yet Claude, called through the Claude API, returns three paragraphs with an introduction. The developer trims the text in code after paying for all of it.

Visible responses get shorter when the prompt specifies the exact output shape, ideally with an example. That cuts output tokens where they are produced:

```
Reply with exactly two lines and nothing else.
Sound: <the sound to practise>
Tip: <one sentence>

Example:
Sound: French u
Tip: Say "ee" while rounding your lips.
```

Lowering `max_tokens` is no substitute, because the model never sees that cap and reaching it cuts the response off mid-thought. The output shape governs the visible reply; shortening reasoning is the job of the effort parameter.